# Two Views From Cox Communications: The President and the Head of AI

Mark Greatrex, president of Cox Communications, and Eric Pace, its Head of AI, were interviewed together in Anthropic's Q&A of June 25, 2026. Their answers approach the same decisions from different positions.

| Topic | Mark Greatrex | Eric Pace |
|---|---|---|
| Why Anthropic | He has become much more discerning about the values of large language model (LLM) partners. He asks who will shape and steer a path to the responsible use of AI, and says Anthropic "comes to the fore." | Much of what Cox needs to meet its responsible AI principles comes out of the box with Anthropic, whereas other options would demand extra work. |
| Evidence cited | Cox earned a 7x return on investment on its first year of AI investment. | Teams' own comparisons back the choice, and he has never seen anybody say they were using Claude and found another model better. |
| Where resources go | Cox kept up its pace of AI investment while trimming much of its other discretionary development, because of the results. | Governance let the team decline many ideas and pursue only those it believed would drive real benefit. |

Greatrex tied his emphasis on values to ownership, describing Cox as a family-owned business focused on doing good. Pace's account centered on how the team operates. He said Greatrex named revenue growth, experience and expense as the focus and gave the team carte blanche within it. Most companies Pace talks to are going after efficiency AI, which he said everyone needs, but Greatrex pushed Cox to look at top-line growth and experience too.